Lena is a freelance translator on a Pro plan with no company policy behind her. She has heard that cloud sessions start with an organization-style guard in place and asks when it steps aside for someone like her.

A Cowork cloud session that asks its organization for managed settings seats Claude Code's `sec-default` mod, which shields an organization's policy from person-installed plugins, by default. That default ends once all of these hold:

- Anthropic's settings route has answered that nothing is set.
- The server has named a Free, Pro or Max plan for the launch's login.
- That login's organization is the one the host launched the session for.
- The host's plan variable agrees or is absent.

At that point it is known that nothing seats the mod, as in the terminal. The change is not permanent: a policy served later brings `sec-default` back.